When developers sign in to an LLM gateway from Claude Code with company accounts, the gateway receives an ID token whose audience is the client ID, unless the administrator asks for something else. The alternative is an access token whose audience is the gateway, and choosing it means `scopes` must also be filled in. The values `"id_token"` and `"access_token"` select between them, and they go in the `bearerTokenType` field of the managed `inferenceIdpOidc` object, which needs Claude Code v2.1.347 or later.